Skills, the directories of instructions, scripts, and resources that Claude loads for specific tasks, are usable in more places than claude.ai and the Claude desktop app. The Claude Code CLI lets you create, install, and invoke skills. The Microsoft 365 add-ins let you use your skills while you work in an add-in.